An equity analyst begins covering medical companies, but the custom skill her team built for Claude (a package of in-house expertise) has benchmarks only for tech, retail, financial and manufacturing firms. She keeps pasting sector thresholds into prompts.

The thresholds can live in the skill itself. The Claude Cookbook custom skills notebook extends its Financial Analyzer skill by adding a `'healthcare'` entry to the `BENCHMARKS` dictionary in the Python script `interpret_ratios.py`:

```python
'healthcare': {
    'current_ratio': {'excellent': 2.3, 'good': 1.8, 'acceptable': 1.4, 'poor': 1.0},
    'debt_to_equity': {'excellent': 0.3, 'good': 0.6, 'acceptable': 1.0, 'poor': 1.8},
    'roe': {'excellent': 0.22, 'good': 0.16, 'acceptable': 0.11, 'poor': 0.07},
    'gross_margin': {'excellent': 0.65, 'good': 0.45, 'acceptable': 0.30, 'poor': 0.20},
    'pe_ratio': {'undervalued': 18, 'fair': 28, 'growth': 40, 'expensive': 55}
}
```

Four ratios are rated excellent, good, acceptable or poor. `pe_ratio` uses a valuation scale of undervalued, fair, growth and expensive. After saving, she uploads the skill directory as a new version.